**Q: A teammate insists that Claude Managed Agents has its own parameter names for domain filtering, different from the Messages API. Is that right?**

Your teammate is mistaken about the names. Both APIs use `allowed_domains` and `blocked_domains` to restrict the sites that Claude's `web_search` and `web_fetch` tools can reach. What changes is the location:

| API | Where the fields go |
| --- | --- |
| Messages API (Available) | On the `web_search` or `web_fetch` tool in the request |
| Managed Agents (Beta, header `managed-agents-2026-04-01`) | On the `web_search` and `web_fetch` entries of the agent toolset |

Matching names don't mean matching rules. Managed Agents caps each list at 64 domains, requires ASCII domains, and doesn't allow a path in `web_fetch` domains.